A board-game café's developer has described a table-booking function for Claude but is unsure which arguments the Python request needs, and would rather copy a known working call than guess.

The single-tool-call example in Claude Platform's tool use tutorial provides one. It calls `client.messages.create` with five arguments: `model` set to `claude-opus-5-6`, `max_tokens` of 1024, the `tools` list of tool definitions, a `tool_choice` of `{"type": "auto", "disable_parallel_tool_use": True}`, and `messages`. Adapted to the café, with `tools` already defined:

```python
import anthropic

client = anthropic.Anthropic()

response = client.messages.create(
    model="claude-opus-5-6",
    max_tokens=1024,
    tools=tools,
    tool_choice={"type": "auto", "disable_parallel_tool_use": True},
    messages=[
        {"role": "user", "content": "Book a table on March 30, 2026 from 7pm to 9pm."}
    ],
)
```

That example is built around one tool call and one result, and it repeats the same `model`, `max_tokens`, `tools` and `tool_choice` in the request that returns the result.